**Q: Build failed, log is enormous. Paste it all into Claude Code?**

Don't paste the whole thing. Pasted text remains in the Claude Code context in full until the session ends, and it is carried along on each later message, which uses up both your usage and your context window (the maximum amount of text the model can consider at once).

Handle it by size. For a log or stack trace where you can spot the problem area, trim it to the relevant 20 or 30 lines and paste only those. For anything large, such as a full build log, a lockfile or a data dump, save it to disk and give Claude the file path, so that it can read selectively.